The reference point for latency comparisons on a Claude API workload is not always the setup running today. If that setup falls short of the quality bar on the eval, the work begins with a hunt for a combination of model, effort and thinking that reaches it. Every later comparison is made against whatever clears the bar. A measured latency search agrees on this handling of a failing baseline in advance, when its decision rules are written down.